**Q: I've been running a lab budget for years and want to check something. My understanding is that every seat on the Claude Team plan for scientists is free, Premium included. Correct?**

Only partly. The Claude Team plan for scientists, which Anthropic announced on Aug 27, 2026, has two seat types with different prices. Standard seats cost a verified lab nothing. Premium seats are discounted rather than free: each costs $15 per month and comes with 5x usage limits. Both offers run for one year, and both depend on the lab being verified. For your budget, count $0 for each Standard seat and $15 a month for each Premium seat during that year.